A coding instructor projects Claude Code sessions in class, and students in the back lose track of where each of Claude's replies ends. He wants a divider under every reply.

A mod, a Claude Code plugin with JavaScript hooks, changes what Claude Code already draws by filtering its `ui.render` hook on a render site, a named place in the interface:

- `UserMessage`, `AssistantMessage`: a message in the transcript
- `ToolUse`, `ToolResult`, `ToolGroup`: a tool call's row, its result, and a collapsed group of calls
- `CommandOutput`: the row a command printed
- `AgentRow`: a subagent's or teammate's row in the agent panel

Replies are `AssistantMessage`. He keeps Claude Code's drawing, obtained from `next(e)`, and adds a line below it:

```javascript
on('ui.render', { component: 'AssistantMessage' }, async ($, e, next) => {
  const { Box, Text } = $.ui.resolve(e)
  const theirs = await next(e)
  return Box({ flexDirection: 'column', children: [theirs, Text({ children: ['-----'] })] })
})
```